**Environments in Claude Tag: what they add**

An environment extends the sandbox in which Claude Tag (Claude in Slack) works. Every channel session runs in a sandbox, and that sandbox starts with a standard set of tools. Giving a channel an environment supplies what the standard set lacks for that channel's work. Typical additions are a language runtime, a database client, a set of environment variables, or broader web access.